Holding a file ID from Anthropic's API, a developer at an architecture studio tries to save that file to disk from Go. The call he picked succeeds but gives him a descriptive record about the file and none of its content.

The Anthropic Go SDK (anthropic-sdk-go) splits these two jobs. `client.Files.GetMetadata` sends GET /v1/files/{file_id} and returns `(*anthropic.FileMetadata, error)`, which is what he called. The content comes from `client.Files.Download`, which sends GET /v1/files/{file_id}/content and returns a raw `(*http.Response, error)` instead of an SDK struct. Each method takes the file ID as a string and then its own parameter type, `anthropic.FileGetMetadataParams` or `anthropic.FileDownloadParams`.

```go
// information about the file
meta, err := client.Files.GetMetadata(ctx, fileID, anthropic.FileGetMetadataParams{})

// the file's content
resp, err := client.Files.Download(ctx, fileID, anthropic.FileDownloadParams{})
```